**Does the Zoom plugin for Claude have any sample code for joining a Video SDK session from a Mac app?**

Yes. The Zoom plugin, found at `partner-built/zoom-plugin` in the GitHub repository anthropics/knowledge-work-plugins, is a Claude plugin for planning, building and debugging Zoom integrations. Its `video-sdk` skill includes an example titled "macOS Session Join Pattern", stored at `skills/video-sdk/macos/examples/session-join-pattern.md`. The example is written in Swift as a single function, whose signature is:

```swift
func joinSession(sessionName: String, userName: String) async throws
```

The function takes the session name and the user's name as strings. It is marked `async` and `throws`, so it runs asynchronously and passes errors up to its caller.